Admins preparing to roll out Claude Desktop through AWS, Google Cloud, or Microsoft Foundry were given two routes by Anthropic on June 22, 2026. Those who want help with planning can contact their account team. Those who want a walkthrough of SSO (single sign-on), policy templates, and pre-rollout validation can follow the deployment guide.